The `params` argument of `client.messages().createStreaming(params)` in the Anthropic Java SDK is a `MessageCreateParams`, made with `MessageCreateParams.builder()` and finished with `.build()`. In this sample request, `.model` selects `claude-opus-5-6`, `.maxTokens` sets the token limit to `64000L`, and `.addUserMessage` supplies the prompt that Claude answers in the stream.

```java
MessageCreateParams params = MessageCreateParams.builder()
    .model("claude-opus-5-6")
    .maxTokens(64000L)
    .addUserMessage("Write a haiku")
    .build();
```